Fine-grained tool streaming sends a tool's input to the client while Claude is still generating it, and Claude Platform rates the feature on two data handling items. On HIPAA the rating is Eligible, so the feature qualifies for HIPAA readiness. On zero data retention the rating is also Eligible, but restrictions apply to Covered Models. Because the API skips buffering and JSON validation in this mode, the client may receive partial or invalid JSON.